Midnight Galaxy is one of the themes in the theme-factory skill, which Anthropic publishes in its anthropics/skills GitHub repository. A skill in that repository is a folder of instructions, scripts and resources that Claude loads dynamically for specialized tasks. The theme is defined in `skills/theme-factory/themes/midnight-galaxy.md`, which describes it as "A dramatic and cosmic theme with deep purples and mystical tones for impactful presentations."